**When an OpenTelemetry collector receives the token that signs model requests**

An organization's OpenTelemetry collector can receive the same access token that signs Claude Code's model requests. In Claude Code 2.1.345 and later, that token comes from in-app Workforce Identity sign-in or in-app Entra ID sign-in. It accompanies model requests to the cloud provider, or to the provider's base URL where one is configured. The collector gets a copy if the admin chose that in the Enterprise Admin Console, by setting the **Collector authentication** field to **Reuse the inference credential**.